**Q: How do I see and control which hosts Claude Tag sessions can reach through a Bundle?**

Use Bundle Domains, the entries that allow or block requests to hosts. Anthropic's beta Organization API has a list endpoint and a create endpoint on the same path:

```
GET  /v1/organizations/claude_tag/bundles/{bundle_id}/domains
POST /v1/organizations/claude_tag/bundles/{bundle_id}/domains
```

List Bundle Domains shows the hosts that the Bundle allows or blocks, newest first by `created_at`. Create Bundle Domain allows or blocks requests in the sessions that can use the Bundle. In an Anthropic-hosted environment, a Bundle Domain does not apply to Claude's fetch tool or to API requests and Git operations on GitHub, so neither an allow nor a block governs that traffic there.